Gareth, a financial coach, has two failed routines. When he writes every email and post himself, he stalls on how to organize them. When he publishes generated drafts untouched, they contain none of what he has learned from years with clients.

The recommended practice for repurposing content with Claude on Claude.ai sits between these: let Claude generate the structure of the content, then personalize it with his own insights. Gareth gives Claude his budgeting article and asks for an email sequence, a thread and podcast talking points. He also asks for an artifact, a single output that shows all the pieces together. Seeing them in one view streamlines his review and helps him pinpoint the areas that need refinement. He marks the spots that feel generic and adds his own observations and stories there.